**Will Ctrl+C kill my Managed Agents session?**

*I'm attached to a long Claude Managed Agents run with `ant beta:sessions connect` and I need my terminal back. I've been avoiding Ctrl+C because I figured it would stop the agent and lose the work.*

You can press it. In the terminal view of `ant beta:sessions connect` (ant CLI 1.32.0 or later), Ctrl+C only detaches your terminal, and the session carries on running. Ctrl+D does the same thing as long as the input line is empty.

When you want to look again, run the command with the same session ID. Reconnecting loads the session's full history, so you also see what happened while you were away. Interrupting a running agent is a different key: Esc.